**What has to be in the TLS cert that runners see when they connect to our self-hosted Agent Proxy, and is it always required?**

That is the listener certificate, and both it and its key are PEM files. The certificate must be signed by the serving certificate authority (CA), allow `serverAuth`, and contain every address that runners connect to among its subject alternative names, each as a `DNS:` or `IP:` entry. The serving CA's own certificate must be a CA (`basicConstraints=critical,CA:TRUE`) that allows certificate signing.

You can skip the listener certificate and key in two cases: the listener is on a loopback IP address, or the proxy sits behind a TLS terminator, meaning a load balancer or another proxy in front that terminates TLS.